**Linking resources whose IDs do not exist yet**

A Managed Agents deployment needs an agent and an environment, which may still be only files in the repository. No IDs have to be looked up. Write `agent: ../agents/summarizer.md` and `environment_id: ../environments/cloud.yaml` in the deployment, or `skills: [../skills/pr-summary]` in an agent, each resolved from the location of the file containing it. Passing the referencing file is enough: the referenced ones are applied as well, dependencies first, and their IDs substituted. This path resolution is done by `ant apply` in the Anthropic CLI.